**Listing an internationalized domain for an agent's web tools**

A site whose name contains accented or non-Latin characters needs attention before it goes on a domain list. The Messages API takes such Unicode entries for its web tools while advising against them. Claude Managed Agents, in beta, does not accept them at all, and the Punycode spelling that begins with `xn--` is the form to use. This ASCII-only rule covers both `allowed_domains` and `blocked_domains` on the toolset's `web_search` and `web_fetch` entries.